A 1M-token context window paired with 128K tokens of max output is shared by many Claude models, old and new, so those limits alone don't single one out. They apply to the Fable models (5, 5.1, 5.2), the limited-availability Mythos models (5, 5.1, 5.2), Opus from 4.6 onward, Sonnet from 4.6 onward, and Haiku 5.5. Even if an older one is still available, developers should default where possible to the latest: Claude Fable 5.2, Claude Opus 5.6, Claude Sonnet 5.6 or Claude Haiku 5.5.